# Troubleshooting brief: a failed host start in Zoom's React Native Meeting SDK wrapper

**Scope.** This brief covers `zoom.startMeeting` in `@zoom/meetingsdk-react-native`, as described by the start-meeting example in the partner-built Zoom plugin for Claude, which lives in Anthropic's knowledge-work-plugins GitHub repository.

**The symptom.** An app tries to start a meeting as host and gets back a native start failure code. According to the plugin's example, that is what `zoom.startMeeting` returns when the ZAK is either missing or expired. The ZAK is the token passed in the `zoomAccessToken` parameter.

**The reference call.** Compare the failing code with the shape that the plugin shows, which imports the `useZoom` hook, obtains an instance from it and awaits `startMeeting`:

```tsx
import { useZoom } from '@zoom/meetingsdk-react-native';

const zoom = useZoom();

await zoom.startMeeting({
  userName: 'host-name',
  meetingNumber: '123456789',
  zoomAccessToken: '<ZAK>',
});
```

**What to check.**

- Is `zoomAccessToken` in the object at all? For starting a meeting as host, the example says that the wrapper's validation treats this parameter as required.
- Does the field hold a real ZAK? The text `'<ZAK>'` only marks where the token goes, just as `'host-name'` and `'123456789'` stand in for the actual `userName` and `meetingNumber`. Code copied from the example needs all three replaced.
- Has the ZAK expired? The example lists an expired token alongside a missing one as a cause of the native start failure code, so a token that is present in the call may still be the problem.

The same plugin also provides a `/debug-zoom` slash workflow for triaging a broken Zoom integration.